**Q: Am I right that the text under the YAML block in a hookify rule is what Claude sees? If so, what should I put there?**

You are right. The markdown content after a hookify rule's frontmatter is the message shown to Claude when the rule triggers.

The hookify plugin's writing-hookify-rules skill says a good message explains what was detected, explains why it is problematic, suggests alternatives or best practices, and uses formatting such as bold and lists for clarity. A shortened form of the skill's example covers all four:

```markdown
⚠️ **Console.log detected!**

You're adding console.log to production code.

**Why this matters:**
- Debug logs shouldn't ship to production

**Alternatives:**
- Use a proper logging library
```